The `k12-lesson-differentiation` skill from Anthropic assumes a default below-level profile for grades 3–5 in its English language arts reference: a fluency ceiling. The term describes a student with adequate decoding accuracy but low automaticity, which taxes working memory and degrades comprehension. For these grades the reference tells Claude to prioritize fluency-supporting structures, namely read-aloud permission, partner reading and echo reading, alongside comprehension scaffolds.